**`audience` on `org_library_submission_resolved`**

`audience` says who can see a published organization library entry. It belongs to the `org_library_submission_resolved` activity, which `GET /v1/compliance/activities` in the Compliance API returns for decisions on submitted skills and plugins. The value "organization" means the whole organization, and "groups" means only the groups listed in `installation_preference_group_ids`. The value is "unspecified" in two cases: on a denial, and on an accepted update to an existing library entry that kept that entry's audience.